Thumbtack is a plugin listed in the Claude marketplace, where it carries the tagline "Find and hire local pros in Claude". The plugin integrates Thumbtack into Claude so that users can take action on home projects. In the listing's wording, "pros" are the local home service professionals a user might hire for such work.